A few exploratory bash commands, then a fan-out that the user never asked for, then a single answer drawn from the subagent reports: this is the expected sequence from `claude-opus-5-6` on a substantive request in the Claude API's Python example. The fan-out is a call to Workflow, a tool defined by the example that runs subtasks in parallel. It is called unprompted because orchestration mode is on, which gives the model permission for the session to run workflows without asking first.